Priya, a finance manager at a regional logistics firm, has closed March and has the variance workbook ready. The board meets soon, and she usually loses an afternoon copying numbers from spreadsheet cells into slide text boxes.

Claude Cowork fits this job. It can take a finance variance workbook and build three board-ready executive slides: a headline page, a drivers page and an outlook page. It writes them out as a .pptx file. Claude Academy lists the workflow as "Variance to exec slides", a Finance use case rated at 10 minutes.

Priya points Cowork at the folder that holds her workbook and asks for a headline page with result vs plan, a drivers page with the top movers, and an outlook page with what carries into Q2. She also tells Cowork to save the .pptx in her close folder.